The Swift package that adds Claude to Apple's Foundation Models framework, announced in beta on June 9, 2026, lets an app divide its work. Quick, local tasks can stay on the device. The app can hand off to Claude when a request needs multi-step reasoning, code generation, web search, or code execution.